If a member of a security team holds neither the Owner nor the Primary owner role in claude.ai, that person can't set up verdict checks by an AI security server and needs someone in one of those roles to do it. The reason is that the setup requires `organization:manage`, a permission limited to those two roles. The feature being configured is Inference hooks, which no organization outside Claude Enterprise can use.